**Confirming that an admin approved a join request**

A user can request to join an organization, and an admin can approve that request. The approval is logged in the Claude Compliance API activity feed, which GET `/v1/compliance/activities` returns, under the type `org_join_request_approved`. Related events have their own types: the user's request is `org_join_request_created`, an admin's dismissal is `org_join_request_dismissed`, and an instant approval is `org_join_request_instant_approved`.